Which quote character goes with which file when the MCP tunnels quickstart (Claude Platform, research preview) is followed in Windows PowerShell? Both YAML files are saved by piping a here-string, PowerShell's multi-line literal, to `Set-Content -NoNewline -Encoding ascii`. The proxy config, `config/mcp-proxy.yaml`, contains the line `tunnel_domain: $env:TUNNEL_DOMAIN` and uses the double-quoted form, `@"..."@`. The Compose file, `docker-compose.yaml`, uses the single-quoted form, `@'...'@`.